**Polls, games and dashboards with a backend as source of truth**

For a poll, a game or a dashboard shared by participants in a Zoom meeting, the Collaborative Apps guide in the Zoom plugin (Anthropic's knowledge-work-plugins repository) recommends letting the app's own backend hold the authoritative state. Clients talk to that backend through Socket.io or WebSocket. The guide places this approach at medium complexity, between its low and high options, and names it the server relay pattern.